**Q: What does the monitoring config look like in the "closing the loop" play from Anthropic's AI-native SDLC playbook?**

The playbook (Louis Claxton, August 21, 2026) shows an example `bands.yaml` for Stage 6: Maintenance that watches CI test failure rate:

```yaml
metric: ci_test_failure_rate
baseline: rolling_30d
rules: western_electric
tiers:
  1sigma: { action: log }
  2sigma: { action: diagnose,
            tools: "Read,Grep,Bash(gh run view *)" }
  3sigma: { action: propose,
            routes: [pull_request, runbook:rollback-deploy] }
```

A deterministic detection script compares the metric with its rolling baseline, using Western Electric rules so that slow drift is caught as well as spikes. Each tier is a distance from that baseline in standard deviations (σ). At 1σ the script only logs. At 2σ it invokes Claude read-only, with the listed tools, to diagnose. At 3σ Claude may act, but only through a pull request or the pre-approved `rollback-deploy` runbook.